Four practices make up one Anthropic marketer's advice for newcomers to Claude Code. The first is to begin small, on a task that is currently done by hand. The second is to write plain-language instructions and keep versions of each document. The third is to run a pilot with a small group committed to helping. The fourth is to turn every correction from users into an explicit rule in the prompt. The advice comes from field marketer Adam Ward, who drew it from building a weekly personalized sales digest and published it on August 24, 2026.